Crustdata, a plugin for Claude, performs enrichment, the adding of further data to a record, for both people and companies. For a person it supplies work emails and phone numbers, full work history and education. For a company it supplies data such as industry, headcount growth, funding rounds, investors, tech stack and web traffic.